**Does the Apollo plugin for Claude need an exact email address to look someone up?**

No. The contact enrichment skill in the Apollo plugin for Claude Code and Cowork can start from a name, an email or a LinkedIn URL. Its marketplace listing also says the lookup works for fuzzy requests where an exact match isn't available. The example given there is "Who is the CEO of Figma?", which names only a role and a company. What comes back, according to the listing, is a full contact card delivered in seconds, containing the person's email, phone, title, location and company details.